**Grader (prompt evaluation)**

A grader is the part of a prompt evaluation workflow that judges what a model produced. It receives the model's output and returns some form of measurable feedback, which serves as an objective signal of output quality. In Claude Academy's Claude with Amazon Bedrock course, that feedback is typically a number between 1 and 10. A score of 10 stands for high quality, and a score of 1 stands for poor quality.